No second package is needed when a Python codebase reaches the Claude API from both ordinary blocking scripts and async code. After running `pip install anthropic`, the developer writes `import anthropic` and picks the client that matches the calling style. Synchronous code constructs `anthropic.Anthropic()`, while asynchronous code constructs `anthropic.AsyncAnthropic()`.

```python
import anthropic

sync_client = anthropic.Anthropic()        # for synchronous code
async_client = anthropic.AsyncAnthropic()  # for async code
```